A ski-resort group runs its snow-report writer through Claude Models on Google Cloud. The developer copies retirement dates from the Claude model catalog into the maintenance plan, then wonders whether they apply to this deployment at all.

That depends on which Google Cloud offering is in use. The catalog's statuses (deprecated, retired) and dates hold for four platforms:

- the Claude API
- Claude Platform on AWS
- Claude Models on Google Cloud (Anthropic managed)
- Microsoft Foundry

Two platforms set their own schedules: Amazon Bedrock and Claude Models on Google Cloud (Google managed).

So the developer first checks whether the resort's setup is Anthropic managed or Google managed. If it is Anthropic managed, the copied dates stand. If it is Google managed, they are not the dates to plan by, and that platform's own schedule is the one to look up.